**Some of my TRES contacts are already tagged. If I import a file with one new tag per address, the new tag gets added next to the old ones, right?**

No, the old tags are lost. The TRES Finance GraphQL mutation that sets tags, `setCustomAccountNameLabelTags(identifier: String!, tags: [String]!)`, replaces an address's existing tags entirely. A contact tagged `["Exchange", "Custodian"]` that is imported with `["Vendor"]` ends up with only `Vendor`. The tres-import-contacts skill in the TRES Finance plugin for Claude Code does not merge tags automatically. If you only want to add a tag, combine it with the existing ones yourself first, for example by writing `Exchange, Custodian, Vendor` in the Contact Tag cell. The skill instructs Claude to flag this overwrite when it updates existing contacts that already carry tags.